# Troubleshooting: a recipient can't open your Claude Code session link

**Symptom:** You shared a Claude Code cloud session or Remote Control session (a local session continued from another device), and the person you sent the link to can't open it.

Check these possible causes.

1. **The wrong address was sent.** The address in your browser may differ from the share link. A **Public** link, the option on Max, Ultra, and Pro plans, also changes when you stop sharing and then share again. Open **Share**, copy the current link, and send that one.

2. **The recipient isn't in the link's audience.** A session whose visibility is **Private** won't open for them. The link also fails for someone who isn't signed in to claude.ai, and a **Team** link, the option on Enterprise and Team plans, fails for someone outside your organization.

3. **Their GitHub account can't read the repository.** This applies when the link requires repository access. Ask the recipient to connect a GitHub account that can read it.

4. **The code isn't in a github.com repository.** If the link requires repository access and the code was uploaded, or it is on a Git host such as GitLab or Bitbucket, the link won't open. Share from a session whose repository is on github.com and wasn't uploaded.

5. **The organization turned sharing off.** Links stop opening while the **Share cloud sessions** setting is off for the organization. Ask an Owner to turn it back on.

Plan changes and deleted sessions can also end a link, so consider those if none of these five causes applies.